To leave 500,000 input tokens per minute of a model's 2,000,000 organization limit for its other workspaces, a Claude API organization can hold one workspace to 1,500,000. The others also get any part of that 1,500,000 that goes unused. Their share is therefore 1,000,000 while the capped workspace uses 1,000,000, and it reaches the full 2,000,000 while that workspace uses nothing. The setting that produces this split is a workspace rate limit.